A developer asking whether Anthropic ever receives the customer's encryption key, or whether stored Claude data is shipped to the customer's key management service (KMS), gets "no" on both counts. What crosses the boundary is a data key, the key that encrypts stored data on Anthropic's side and that the KMS wraps or unwraps. The customer's key never exits the KMS, and no duplicate of it is kept at Anthropic. These are properties of customer-managed encryption keys (CMEK).